**Q: I like steering a Managed Agents session with `system.message` events. Can I count on that across AWS, Google and Microsoft platforms?**

Not on all of them. The `system.message` event is the Managed Agents form of mid-conversation system messages, which add a system instruction partway through a session. Claude Platform on AWS lists the feature for Managed Agents as well as for the Messages API, and so do the Claude API and Claude Models on Google Cloud (Anthropic managed).

Amazon Bedrock (bedrock-runtime), Claude Models on Google Cloud (Google managed) and Microsoft Foundry, hosted on Anthropic or on Azure, list only the Messages API. There you append a `role: "system"` message to `messages`, and bedrock-runtime requires InvokeModel rather than Converse. Supported models vary by platform.